**Q: Bedrock let me keep `computer_20251124` on Claude Sonnet 5.5, so Sonnet 5.6 on Bedrock will take it too, yeah?**

It won't. Claude Sonnet 5.6 and Claude Opus 5.6 reject the earlier computer use tools, and that includes Amazon Bedrock. The allowance you relied on for Sonnet 5.5 doesn't extend to these two models.

Switch to `computer_toolset_20260801`. The toolset is generally available and needs no beta header. That is a change from what you've been using: `computer_20251124` and the versions before it are beta on all five platforms, which are the Claude API, Claude Platform on AWS, Bedrock, Google Cloud Vertex AI and Microsoft Foundry.